Before anyone drafts a Bluesky post or reports on an account, the right handle, DID, account identity, audience and brand voice can be fixed in place first. Automations.app built a skill for this preliminary step into its Claude marketplace plugin, Bluesky Posts Skills. The skill that pins those details ahead of drafting or reporting is called `bluesky-account-identity-brief`.